# Design note: a retry layer for the Claude Tag API

**Context.** A service automates Claude Tag in Slack through the Claude Tag API, which is in beta for Claude Enterprise organizations. It needs one policy for resending failed requests.

**No idempotency keys.** The retry layer can't rely on an `Idempotency-Key`, because no endpoint takes one. It classifies operations instead.

**Create Bundle is excluded from blind retries.** A Claude Tag Bundle holds instructions, credentials and domain entries, and a second create call makes a second Bundle. After a timeout or `5xx` on this call, the layer waits a short time, lists the organization's Bundles, and resends only if the intended one is missing.

**Other changes may be resent.** A repeat leaves the resource as the original request did. Attaching a Bundle a second time, for instance, answers `200` and returns the existing Bundle target (the resource whose ID starts with `btgt_`).

**`429` follows the header.** Whatever caused the `429`, the layer sleeps for the seconds given in `retry-after` and sends the request again. This also covers channel setup, which can return `429` because of rate limits on Slack's side.

**Unknown values don't crash the layer.** `error.details.error_code` might gain values at any time, so a code that the layer doesn't recognize falls back to handling by HTTP status. The same openness applies to the `type` of a guest policy, reply mode, setting's source, Bundle target, credential's authentication and domain entry's action. The layer stores an unfamiliar value as a plain string.